The seen-in-session rule for `web_fetch` in Claude Managed Agents (beta) limits the tool to URLs that already appeared in the session, which lowers the chance that injected text builds a URL carrying private data. It is a partial defense: end-user text, search results, fetched pages and custom tool results can still introduce URLs. Keep `allowed_domains` set on the tool. Limit the environment's network as well, because a domain list on `web_fetch` does not limit `bash`. The Messages API has a similar rule with a different list of sources.